**Q: Surely `latest` and the newest version number are the same thing for a skill? A teammate wants them unified across our multi-agent setup before we take self-hosted Claude Managed Agents from 0.17.0 to 0.20.0, and it feels like busywork.**

Your teammate is right. Releases after 0.17.0 began refusing to start sessions when a coordinator agent and its subagents write one skill's version differently. The comparison is on what's written, so `latest` counts as different from the newest version number.

Choose a single value for each shared skill, either `latest` or one number, and use it in the coordinator and in every subagent. After you update the subagents, point the coordinator to the updated ones.